**Proxy authentication and Managed Agents multiagents in Java**

A Java application that has to authenticate to a proxy received client support for that on 2026-05-06. The same date brought several Claude Managed Agents capabilities to Java: multiagents, outcomes, webhooks and vault validation. The release of the Anthropic Java SDK that contained all of these was 2.30.0.